When every image in a PDF has to come out quickly and without losing its original quality, one shell command is enough. Anthropic's pdf skill, in the advanced reference kept at skills/pdf/REFERENCE.md in anthropics/skills, describes two methods for pulling out figures and marks one of them as fastest. That method is the poppler-utils tool `pdfimages` called with `-all`, shown here on a file named `document.pdf`.

```bash
pdfimages -all document.pdf images/img
```